The late-judge failure is what `prompts/00b-judge-setup.md` exists to prevent in Anthropic's Claude Code Migration Kit. All three of the kit's test runs built their judge inside Step 6 instead of before Step 1. In Run 1, the Python → TypeScript port, the parity referee that compared the port with the original shipped two comparator bugs and reported 12/12 false divergences before it could be trusted. RUN-NOTES.md says the 00b prompt was reconstructed from the blog's stated method plus that Run 1 lesson.